Validate External Key, an endpoint of the Claude API's beta organization API, tests a key by using it. On each call, Anthropic performs an encrypt/decrypt roundtrip against the configured KMS key. It waits up to 30 seconds for that roundtrip to produce a result. A completed, working roundtrip is reported as `success`, while one that fails or times out is reported as `failure` together with an error message.